An operations analyst named Aiko wants to save what an Artifact contains right now. She has its identifier, and she has no interest in picking out a particular version.

Anthropic's Compliance API serves this need with Download Code Artifact Content, one of the endpoints in its Code section. The request needs only the Artifact's identifier in the path:

```
GET /v1/compliance/apps/code/artifacts/{artifact_id}/content
```

The endpoint streams the Artifact's current content as the response body. That content comes in chunks with no `Content-Length`, so Aiko's script reads the stream to its end and does not rely on a declared size. If she later needs one specific version, a different endpoint, Download Code Artifact Version Content, takes a `{version_id}` as well as the `{artifact_id}`.